**What 401 means for a Safety Cases API message read**

HTTP 401 on a message read (a request to read a flagged message through the Safety Cases API) points at the credential itself: it is invalid, expired, or revoked. The fix is to get a new one. On Claude Platform, the credential in question is an access token for flagged messages, and you should also unset `ANTHROPIC_AUTH_TOKEN` if an old token is still stored there.